Marisol runs a small bakery and talks with Claude most days. She has a product photo, a menu document and a short video to deal with, and she wonders whether any add-on would let her work on all three without leaving the chat.

The Claude marketplace lists a plugin from Adobe called Adobe for Claude, under the tagline "Design, combine, and edit with Adobe pro tools". According to its listing, it brings creativity and productivity capabilities from nine Adobe products directly into a Claude conversation: Acrobat, Photoshop, Lightroom, Illustrator, Firefly, Premiere, Adobe Express, InDesign, and Stock. That suits Marisol because those capabilities come into the conversation she is already having. To get the plugin, she uses the "Add to Claude" link on its marketplace page, which opens in a new tab.